Two conditions should hold before you ask a Claude Managed Agents (beta) agent to show the program it wrote to run many agents on your request: the run of that program has ended, and the session is `idle`. The request itself needs two parts, one asking for the exact wording and one ruling out a new run. For example: "Print the workflow that you started the run with, word for word, in one code block. Do not start another run." Send it as a `user.message` to ask for the workflow.